**Our ops agent on Claude Fable 5.2 can drop tables and delete buckets. We want it to stop pausing so much. What should stay in our application?**

Your own confirmation step for risky or irreversible actions. A persistence prompt, such as Anthropic's suggested "Finishing work" system prompt text, tells Claude Fable 5.2 to keep going while it still owes work, and one result is that the model asks for permission less often.

The suggested text does say that it doesn't override the need for confirmation on risky or destructive actions. That sentence doesn't replace a check you control. Let the prompt cut needless pauses over errors and timeouts, and keep a confirmation in front of operations like dropping a table or deleting a bucket.